Handling existing sessions after a risk detection fix in Claude Managed Agents follows a set order. First, interrupt any of the agent's sessions that are running. Next, go through each of the agent's sessions and either update its tools or archive it. The archive option needs care, because it can't be undone and an archived session can lose its files.